Before letting Claude Cowork use the web, an administrator at an architecture practice on a Team plan draws up a comparison table. She assumes one way of browsing must come with stronger protections than the other and plans to pick on that basis.

That row of her table comes out even. The Cowork built-in browser (Claude's own browser in the desktop app) and Claude in Chrome (the extension for a user's own Chrome browser) run the same three safety layers. Claude shows a per-site permission prompt before acting on a new site. A blocklist covers high-risk sites. Safety checks run on every action.

What differs is elsewhere: the built-in browser needs no installation and is separate from users' logins, while the extension uses accounts already signed in.